# Worked Example: A Study Plan for Building an Agent on the Claude API

Priya's team wants to build an agent with the Claude API, and she is asked to assemble a study plan from Claude Academy's Claude Platform page.

She makes Building with the Claude API the core of the plan. Agents and tool use are both among its topics, together with prompting, RAG (retrieval-augmented generation), MCP (Model Context Protocol), and production patterns. Because the course spans the full spectrum of working with Anthropic models through the Claude API, it is long: 67 lessons, 8 quizzes, and about 9 hours.

Two shorter courses come next. For a course devoted to tools, she adds "Tool use with the Messages API", which has 9 lessons and 1 quiz. For evals, meaning evaluations, she adds "Introduction to evals", with 4 lessons and 1 quiz. The three courses together come to 80 lessons and 10 quizzes.

Priya then builds a reading list from the links that the same page recommends. Four articles on www.anthropic.com have agents in their titles:

- "Building effective agents"
- "Writing effective tools for agents"
- "Effective context engineering for AI agents"
- "How we built our multi-agent research system"

The page recommends two more items, and she includes them at the end. "Contextual retrieval" is a fifth article on www.anthropic.com. The "Prompt engineering overview" is hosted on a different site, platform.claude.com, so she records that address separately in the plan.